**Q: A script in our Claude Tag session sends its own GitHub token in `Authorization`, but the token seems ignored. We use Anthropic-managed git and a self-hosted Agent Proxy. Why?**

With Anthropic-managed git, Anthropic makes the session's GitHub requests, and the self-hosted Agent Proxy (public beta, for self-hosted environments) relays them to Anthropic. The proxy removes `Authorization`, `Proxy-Authorization`, and any headers you set it to remove. Your script's token therefore isn't used, and the relayed request runs with the session's Anthropic-managed git access.

For each relayed request, Anthropic receives cookies, tokens in the query string, the request body, and GitHub's response. Values in a query string or a body aren't removed, so a token placed in either one reaches Anthropic.